**First time using the Spend Limits API from Python. Some rows print `None` for the cap. Is data missing, and how should my loop deal with it?**

Nothing is missing. A null `amount` means that the Claude Enterprise member has no cap, so label it "unlimited". Your loop should also confirm that the row's scope type is `"user"` before it reads `scope.user_id`:

```python
client = anthropic.Anthropic()

effective_limits = client.beta.organization.spend_limits.effective.list(
    user_ids=["user_01AbCdEfGh", "user_01JkLmNoPq"], limit=100
)

for effective_limit in effective_limits:
    scope = effective_limit.scope
    if scope.type == "user":
        amount = effective_limit.amount or "unlimited"
        print(f"{scope.user_id}: {amount}")
```

Don't confuse null with the string `"0"`, which means included usage only. Amounts are decimal strings in minor units, such as cents. The method sits in the SDK's beta namespace and requires an Enterprise Admin API key with `read:spend_limits`.